Having tool uses cleared through context editing takes three choices in a C# program that calls the Claude API. The client path is the beta one, `client.Beta.Messages.*`. The beta flag is `context-management-2025-06-27`, and a developer should not substitute `compact-2026-01-12`, which is meant for `BetaCompact20260112Edit`. The edit placed in the config's `Edits` list is `BetaClearToolUses20250919Edit`, shown here with one of its optional settings.

```csharp
var response = await client.Beta.Messages.Create(new MessageCreateParams
{
    Model = "claude-opus-5-6",
    MaxTokens = 4096,
    Betas = ["context-management-2025-06-27"],
    ContextManagement = new BetaContextManagementConfig
    {
        Edits = [new BetaClearToolUses20250919Edit { Keep = new BetaToolUsesKeep(3) }]
    },
    Messages = [ new BetaUserMessageParam { Content = "..." } ],
});
```